A chain of fitness studios started with one server for its class-booking tools and later added two more. The original machine now presents a fresh certificate, and the developer is tempted to rerun the installer on the other two so that they catch up.

Copying is the right move for a Claude Enterprise MCP tunnel on Docker Compose. When the install switches to a certificate authority (CA) that setup added, the new server certificate has to be copied from the first host to every added host. An added host uses its first host's CA, so each one needs the certificate that the new CA signed.

Setup belongs only on the first host. Run on an added host, it can add a second CA to the tunnel and replace that host's certificate. The tool call test waits until each added host has the new server certificate.